# Briefing for Advisors: What an alts-brief Run Hands Back

**Subject:** the alts-brief skill in Anthropic's Claude for Financial Advisors plugin, which prepares a meeting brief on a client's alternative investments.

**In the chat.** Claude is instructed to open its response with the Executive Summary, the same short summary that opens the brief. Two to four directions for going deeper follow, limited to ones this run can actually deliver. If no platform read returned positions, expect fewer directions or none.

**In the file.** The position table and the flags, which mark items needing attention, stay in the brief and are not walked through in chat. Because the skill treats client data as confidential, only what is needed for the review at hand is included.

**Coverage.** The brief addresses the alts sleeve, the alternative-investment part of the portfolio. Whenever you want the whole household picture rather than just alts, the brief points you to the portfolio-rebalance-review skill (`/portfolio-rebalance-review`), which handles the full multi-asset-class drift review and rebalance prep.

**Actions left to you.** A run never starts a transaction. If the review leads to a subscription, the funding of a capital call, or a redemption, you carry it out through your normal workflow on your alts platform, CAIS and iCapital being two examples.